**404 from the Claude API when regenerating an org webhook secret. URL is right. Why?**

Check your headers first. Each request to `POST /v1/organizations/webhooks/{webhook_endpoint_id}/regenerate_signing_secret` has to carry this beta header:

```
anthropic-beta: webhooks-2026-10-07
```

Leave it off and the Claude API answers `404`, precisely as though the API did not exist, so the status code gives no hint that a header is missing. Organization webhook endpoints are in beta, and the header is required on every request. If you are already sending it and still see `404`, the other documented cause is that Anthropic has not yet turned on organization webhook endpoints for your organization.